Without a script that scores a Claude-powered app and a starting number to compare against, edits to its prompts or code amount to editing and hoping. Measurement therefore comes before iteration. A developer in this position runs `/claude-api build-eval` to get the eval script and the baseline score, then returns to `/claude-api hillclimb` with both in hand to start the improvement loop.